**Effort as the first lever for shallow reasoning on Claude Sonnet 5**

The effort parameter, which tunes intelligence against token spend, is the first thing to change when Claude Sonnet 5 reasons shallowly on complex problems, including hard workloads at `medium`. Raising it to `high` or `xhigh` is preferred over prompting around the issue. If latency requires staying at `low`, targeted guidance can be added to the prompt:

```text
This task involves multistep reasoning. Think carefully through the problem before responding.
```